The latest retained Claude API call determines what `tags` shows on a Claude Compliance API local session. Tags are labels that users in eligible Claude Enterprise organizations set on Claude Code or Cowork sessions on their machines. An edit becomes visible only once the session makes its next call, and the Activity Feed keeps no entry for it. Polling the session list with overlapping `updated_at.gte` windows keeps your copy current.